Priya, an independent consultant, is about to promise a client overnight turnaround on every request, on the theory that her $200-per-month Claude web subscription will always be available and bounded only by its weekly allowance.

That promise assumes more than the Claude Ultra plan offers. Ultra has a weekly usage limit across all models and a separate weekly limit for Fable, but additional limits may apply as well. Anthropic may, at its discretion, limit usage in other ways, for example through weekly and monthly caps or through limits on model and feature usage. The purpose is to manage capacity and ensure fair access for all users. Anthropic also doesn't guarantee uninterrupted service.

Priya can still use Ultra for the work, with 10 times the Pro plan's weekly usage. Her client deadlines should leave slack for a cap or an interruption that she didn't anticipate.